**Making call themes something product and marketing can size**

Product and marketing teams need to judge how big a customer theme is and to hear how customers phrase it. When Claude Cowork clusters call transcripts, the prompt can secure that by demanding evidence per theme. The line that does so in the suggested prompt reads: "For each theme give me the count, the best one-line quote, and which accounts said it."